`maxTokens` in PHP, `.maxTokens()` in Java, `MaxTokens` in Go, and `max_tokens` in Python all name the same request setting. On Claude Models on Google Cloud (Google managed), that setting keeps one value from the first request of a turn through every resuming request when these four SDKs combine prompt caching with Resumable Messages (beta). This takes the place of the general rule for that platform, which puts `messages` ahead of `resumption` and other changing top-level fields. For example, both the original and the resuming request would carry:

```json
{
  "max_tokens": 4096
}
```